# How to Run a Feature and a Bug Fix Side by Side in Claude Code

This procedure lets you build a feature in one Claude Code session while Claude fixes a bug in another, without their edits colliding. It relies on git worktrees, each of which is a separate checkout on its own branch.

**1. Confirm that the repository has a commit.** A worktree is created from an existing commit, so a repository with no commits needs its first one before you continue.

**2. Start the feature session.** Pass a name for the worktree:

```bash
claude --worktree feature-auth
```

**3. Start the bug-fix session in a second terminal.** Use the same command with a different name, which gives you an isolated parallel session:

```bash
claude --worktree fix-login-error
```

**4. Decide whether either change needs your review first.** Plan mode is meant for such changes, because Claude reads files and proposes a plan before it starts the work. The command that starts Claude Code in plan mode is:

```bash
claude --permission-mode plan
```

While the mode is active, the status bar displays `⏸ plan mode on`.

**5. Choose how to watch the sessions.** Separate terminals work, with one session in each. If you would rather monitor parallel sessions from a single screen, use Claude Code's background agents.

The three features answer different needs. Worktrees keep concurrent edits apart, plan mode lets you see the approach ahead of the work, and background agents bring the monitoring of parallel sessions onto one screen.